**Q: I'm new here and noticed Claude answering people in our team channel. Am I allowed to give it tasks, and do I get charged?**

Go ahead. That's Claude Tag, which brings Claude into Slack for Team and Enterprise organizations. By default, anybody in a channel it's in can mention `@Claude` and hand it work, though an Owner can restrict who may use it. You don't pay for it personally: channel work bills to the organization. If Claude Tag isn't in your channel yet, the setup has to be run by an Owner in your Claude organization, so that's the person to ask.